Facing forty citations and one afternoon, a reviewing attorney needs to know which to check first.

The reg-gap-analysis skill in the AI Governance plugin of Anthropic's claude-for-legal repository has Claude tag citations drawn from model knowledge in three tiers instead of one blanket "verify" tag. `[settled]` marks stable, well-known statutory and regulatory references unlikely to have changed, such as GDPR Art. 22, the existence of Regulation (EU) 2024/1689 as the EU AI Act, and the Colorado AI Act as C.R.S. § 6-1-1701 et seq. These should still be verified before filing, at lower priority.

`[verify]` marks real citations that should be verified, including specific delegated or implementing acts, regulator guidance, standards, enforcement actions, case holdings, thresholds, effective dates and phase-in provisions. `[verify-pinpoint]` marks pinpoint citations, such as specific article or paragraph numbers, which carry the highest fabrication risk.